A skill's description tells Claude when the skill, a unit of knowledge or workflow in a Claude plugin, matches the current work. Focused skills with specific descriptions tend to activate more reliably than broad ones, and Claude composes multiple skills when a task spans several areas. If a skill isn't loading when expected, its description is likely too vague. It should be structured around three things: what the skill does, when to use it, and what it covers.